Looking for a password field has cost the developer of a bowling-alley lane booker twenty minutes. He has typed the address of the alley's tool server into his agent definition, the server requires a login, and he cannot see where the secret should go.

In Managed Agents on Claude Platform, the address and the secret live in different places. The URL of an MCP server, which supplies tools to the agent, goes on the agent as an `mcp_servers` entry with `type: "url"`, `name` and `url`, and with no auth. Credentials go in a vault, a store that the session attaches through `vault_ids`. The TypeScript SDK calls sit under `client.beta`.

```typescript
// Inside client.beta.agents.create: the address only
mcp_servers: [
  { type: "url", name: "my-tools", url: "https://my-mcp-server.example.com/sse" },
],
```

```typescript
// The session brings the credentials
const session = await client.beta.sessions.create({
  agent: agent.id,
  environment_id: environment.id,
  async_tools: { type: "enabled" },
  vault_ids: [vault.id],
});
```